Seeing `budget_tokens` in one Claude integration and an effort setting in another points to two separate thinking modes. The manual mode built around `budget_tokens` is found on earlier Claude models and is called extended thinking. The mode that leaves the amount of thinking to the model, with effort as the steering control, is called adaptive thinking. Claude Opus 5.5 uses the adaptive one, always on.